During a security review of a genealogy site, a tester starts a Claude login, copies the return link, and opens it in a colleague's browser. The colleague lands in the tester's account. The back end had found the pending login by reading the random value in the link and fetching whichever record matched.

Sign in with Claude, a Beta Service, expects the comparison to run the other way. The `state` value created when the sign-in starts is stored with that browser's session. On the callback, the back end reads the stored value from this browser's own session and checks the callback's `state` against it. Using the callback's `state` as a lookup key lets a forwarded link sign a user in as someone else.

When `state` or `iss` is missing or doesn't match, the site stops and redirects to an error page, so the code isn't left in the address bar.